**Our company accepted the Platform Zero Data Retention terms already. For a second AWS account on Bedrock, does the admin have anything left to do?**

Less, but still something, and on a clock. After the Anthropic Verification Portal opens, an admin who can accept the terms has 10 minutes, in that browser, to sign in to the chosen organization and link the AWS account. Signing in is required even if the browser is already signed in, and linking is required even if the account is already linked to that organization. If asked what the account is used for, the admin chooses **Customer use**.

Normally the third step for zero data retention (ZDR) on Amazon Bedrock is accepting the **Platform Zero Data Retention terms**. Since your company has accepted them, linking is enough.